The browser and computer toolsets are beta classes in Anthropic's Python and TypeScript SDKs for building agents that act through a graphical interface. An agent built on the browser toolset works inside a web browser, and one built on the computer toolset works on a desktop. Because Claude operates the application itself, such an agent can use software that has no programmatic interface.